An architecture practice has a strict house style: set headings in proposals, a fixed look for slides, a standard way of writing spreadsheet formulas, and numbered clauses. The studio coordinator needs one part of a long proposal rewritten and fears spending the evening repairing the formatting of everything around it.

Claude for Microsoft 365, Anthropic's product that puts Claude inside Excel, PowerPoint, Word, and Outlook, uses the rules that the user already has. It inherits four things: heading styles, slide masters (the design rules of a PowerPoint deck), formula conventions, and numbering. Anthropic presents this as the way users stay on brand.

One section can also be edited without disturbing the rest. The coordinator can ask Claude to rewrite that single part in Word, where the result follows the practice's heading styles, the clause numbers stay intact, and the edits appear as tracked changes.